**Q: Both subagents in my pair are tiny, and it's obvious the merged one would just get folded into the main agent next. I believe the single-agent-loop-kit lets me skip the merge in that case. True?**

True. Step 2, "Merge two subagents," in Anthropic's single-agent-loop-kit allows this shortcut under two conditions: both subagents are thin, and the merged agent would obviously be folded next. When both hold, you can fold the pair straight into the main agent with step 3 instead. Folding, in the kit's terms, means turning a subagent into a skill and tools in the main agent. Although two subagents are involved, the kit still counts this as one change with one eval run.